`recording.transcript_completed`, `recording.completed` and `meeting.ended` are the Zoom webhook events that the Zoom plugin's AI Companion Integration guide uses to detect ready AI content. The first signals a ready transcript. The second means recording processing is complete and may include a summary. The third means the summary will be generated soon. The example handler takes the meeting UUID from `payload.object.uuid` and ends with `res.sendStatus(200)`:

```javascript
case 'recording.transcript_completed':
  // Transcript is ready
  console.log('Transcript ready for meeting:', payload.object.uuid);
  fetchAndStoreTranscript(payload.object.uuid);
  break;
```